**Q: We want each request from Claude Desktop on 3P tied to a specific employee, with our MFA applied. Which gateway credential does that, and what does the gateway need to do?**

Choose single sign-on. In Claude Desktop on third-party (3P), it gives you per-user attribution and your identity provider's enforcement, such as MFA and conditional access. Each user signs in at your identity provider with their own work account, the provider issues a token, and the app sends that token to your self-hosted LLM gateway. You configure the gateway to check three things on the token: its signature, its audience, and its issuer. Single sign-on for an LLM gateway has its own setup procedure, which you follow in place of the standard "Configure the app" step.